**Getting a fixed JSON shape back**

Nadia extracts dish names from restaurant menus into a database. Her prompt pleads for "JSON only", and her parser has a pile of cleanup rules.

Structured outputs in the Claude API fit her case. The `output_config.format` parameter specifies Claude's output format as an object with `type: "json_schema"` and a `schema` that holds the JSON schema:

```json
{
  "output_config": {
    "format": {
      "type": "json_schema",
      "schema": {
        "type": "object",
        "properties": {"dish": {"type": "string"}},
        "required": ["dish"]
      }
    }
  }
}
```

`output_config.format` replaces the deprecated `output_format` parameter, which will be removed in a future release. A sibling field, `output_config.task_budget`, has a different purpose: it configures token budget tracking across contexts. Both fields are optional, and the beta `POST /v1/messages/count_tokens` endpoint accepts `output_config` with them.